Developers building a product or tool on top of Claude Code usage data can tell Anthropic which application is making the calls, which helps Anthropic understand usage patterns. In cURL this takes one extra line:

```bash
curl "https://api.anthropic.com/v1/organizations/usage_report/claude_code?starting_at=2025-09-08" \
  -H "anthropic-version: 2026-10-21" \
  -H "x-api-key: $ANTHROPIC_ADMIN_KEY" \
  -H "User-Agent: YourApp/1.0.0 (https://example.com)"
```

The final line sets the `User-Agent` header, which Claude Code Analytics API integrations should include.